**Looking up tax filings with Claude**

When a question concerns filings held in Anrok, Claude can list the filings, get a filing summary, list filing remittances, or list filing transaction IDs. The tools for those lookups are `list_filings`, `get_filing_summary`, `list_filing_remittances` and `list_filing_transaction_ids`, in that order. They are the four filing tools of the Anrok plugin, found in the Claude marketplace at claude.com/marketplace/plugins/anrok.